**Q: Which parts of a SKILL.md does skill-creator fill in?**

After interviewing the user, the `skill-creator` skill from anthropics/claude-plugins-official has Claude fill in these components of SKILL.md, the file that defines a skill:

- `name`: the skill identifier.
- `description`: when to trigger and what the skill does.
- `compatibility`: required tools and dependencies. This one is optional and rarely needed.
- The rest of the skill.

Its own file shows the `name` field in use:

```
name: skill-creator
```

Of these components, `description` is the one that skill-creator calls the primary triggering mechanism, so it carries both what the skill does and the contexts for using it.